On Microsoft Foundry, where Claude is hosted changes which models get SDK-side retries after a refusal. Azure hosting limits support to Claude Haiku 5.5, Claude Sonnet 5.5 and 5.6, and Claude Opus 5 and 5.5. Claude Opus 5.6 and the Fable and Mythos models, all supported when Foundry is hosted on Anthropic, are not on the Azure list. The feature with these limits is client-side fallback, beta middleware for the Messages API.